Midway through a call, a prospect asks an account executive whether the product can do something specific. Finding out usually means messaging half the company and replying later.

Campfire, which builds an AI-native ERP for finance teams, handles this with Claude Tag, Claude added to a Slack channel. According to the Claude Tag guide for startups (November 13, 2026), Campfire's CX (customer experience) channel "exploded in popularity." Sales uses it "to validate certain functionality during prospect conversations," rather than having to "ping 10 different people."

The guide says this type of channel is particularly effective because sales can answer in the moment, while the customer is paying attention, and can operate more independently and confidently in early customer conversations.

Nancy Jin, AI engineering manager at Campfire, said: "Claude Tag basically acts as our central knowledge base."